For a camera maker's help portal, a developer wants one agent with two tools: a toolset and a custom documentation search. He wonders how a list of several objects fits into a single command without a separate file.

The `ant` CLI, which calls the Claude API from the shell, builds arrays from repeatable flags. Every use of `--tool` adds one element to the array, and `--event` behaves the same way. He writes the flag twice on `ant beta:agents create`, a command in the beta namespace:

```bash
ant beta:agents create \
  --name "Research Agent" \
  --model '{id: claude-opus-5-6}' \
  --tool '{type: agent_toolset_20260401}' \
  --tool '{type: custom, name: search_docs, description: Search the documentation, input_schema: {type: object, properties: {query: {type: string}}}}'
```

The request then holds two tools: `agent_toolset_20260401` and the custom `search_docs`. A third tool would be a third `--tool` flag.